HumanLayer began using Claude Code as soon as Anthropic launched it, applying it to experiments with alternative product ideas and pivot angles; the team already favored Claude models for coding. "We just wrote everything with Claude Code," Dexter Horthy said. He added that when the Claude Agent SDK launched with Opus 4 and Sonnet 4, enabling headless agent execution, the team knew it was going to be a big deal.